Before switching on a Claude-based ticket router, the developer at a dental-supplies wholesaler is asked to promise concrete gains to the owner, who pays a team of twelve agents. He needs realistic targets for output and for spending.

Agent productivity looks at how many tickets agents can handle effectively once the routing solution is in place. He tracks it as tickets resolved per agent per day or hour, and aims for a 10–20 percent improvement after implementing the new routing system. An agent who closes 40 tickets a day would move to 44–48.

Cost per ticket is the average cost to resolve each support ticket, which efficient routing should help reduce over time. Benchmarks vary widely, but many organizations aim for a 10–15 percent reduction after implementing an improved routing system. Both criteria are useful with or without a large language model.